A new hire reading through his team's Claude-based on-call setup wants to find what keeps each incident safe: what makes Claude back up its claims and leaves the fix decision to a person. He assumes that the grading process does this.

In Anthropic's On-Call Kit, that assumption is wrong. The per-incident safety property has three parts: evidence links, a human deciding mitigation, and verification against baseline. According to the kit's `eval/replay.md`, these are enforced by the rules in CLAUDE.md, not by the replay evaluation.

The replay evaluation has a different job. It grades the playbooks using resolved incidents, and a bad grade leads to a proposed diff to a playbook file. The new hire should therefore open the kit's CLAUDE.md to see how safety is enforced during an incident, and read `eval/replay.md` to learn how playbooks are graded.